Sofia manages a nonprofit's volunteer program, and her Astravue workspace has collected clutter: an outdated file attached to a task, checklist steps nobody follows, a custom field from an old campaign and a filter she no longer uses. She asks whether Claude can remove things as well as add them.

The Astravue App for Claude includes deletion tools such as these:

```
astravue_delete_attachment
astravue_delete_checklist_item
astravue_delete_custom_field
astravue_delete_custom_field_option
astravue_delete_filter
```

The outdated file falls to `astravue_delete_attachment` and the unused steps to `astravue_delete_checklist_item`. Sofia can drop the whole campaign field with `astravue_delete_custom_field`, or remove a single choice from a field with `astravue_delete_custom_field_option`, and `astravue_delete_filter` clears the old filter. The app's listing states that requests run with her own Astravue permissions and that write actions are scoped to the work items she names.